Someone who wants a ready-made structure for a campaign brief in Claude Cowork can begin with a command that is already organized around objective, audience, message, and metrics. Its output is a complete brief that states the objectives, audience, and messaging, lays out a channel strategy and a content calendar, and ends with success metrics. That command is /campaign-plan, part of Claude's Marketing plugin.